**The fingerprint stored with a message thread**

The fingerprint is one of three things that the Claude API stores for a message thread (beta, Messages API `thread` parameter). The other two are the conversation sent to the model and the `system` and `tools` values from the create request, which is the request that starts the thread. The fingerprint covers the fixed fields, the request fields whose values have to stay the same across turns. A later request with a differing fixed field gets a 400 `thread_fingerprint_mismatch` error whose message names the fields. A new value requires a new thread.